`Plugin archive integrity check failed`, seen while installing someone else's Claude Code plugin, means the downloaded zip doesn't match the `sha256` digest pinned in the marketplace entry. The entry may have been corrected since your copy of the catalog was fetched, so refresh it in a session and retry the install:

```text
/plugin marketplace update <name>
```

If the digests still disagree, ask the marketplace owner which file they pinned before you install.